While drawing a network diagram for a recipe-planning app's back office agent, a developer reaches the box labeled "agent server" and has to decide whether an arrow goes from it to Anthropic. The team runs the server on its own infrastructure.

For self-hosted Claude Managed Agents, the answer depends on the inference provider, which is the service that answers the server's model calls. The default inference provider is the Claude API, and another provider can be configured in its place.

The server connects directly to Anthropic only when the provider is the Claude API. If the team has kept the default, the diagram needs that arrow. If the team has configured a different provider, the arrow for model calls points to that provider. A missing direct arrow doesn't always mean Anthropic is uninvolved: with Microsoft Foundry, Anthropic still operates the model and processes the calls.